# The canvas-design skill and its two-step method

A skill is a folder of instructions, scripts and resources that Claude loads dynamically to do better on a specialized task. Anthropic publishes a collection of skills in the GitHub repository anthropics/skills, and one of them, canvas-design, is defined in `skills/canvas-design/SKILL.md`. Its purpose is to create beautiful visual art in .png and .pdf documents using design philosophy. According to its description, the skill should be used when the user asks for a poster, a piece of art, a design or another static piece.

The instructions divide the work into two steps. Claude first writes a design philosophy and saves it as a .md file. It then expresses that philosophy on a canvas, which is a .pdf file or a .png file. These three formats are the only outputs the skill allows.

The term "design philosophy" has a particular meaning here. It refers to an aesthetic movement, and the skill states that it is not a layout or a template. The movement is to be interpreted through form, space, color and composition, and through images, graphics, shapes and patterns, with minimal text serving as a visual accent. The skill offers an analogy for the sequence: step one resembles writing a manifesto for an art movement, and step two is the making of the artwork.

The balance of the finished piece is given as a ratio. Artifacts should be 90% visual design and 10% essential text. To prepare for that result, the philosophy must emphasize visual expression, spatial communication, artistic interpretation and minimal words. The skill puts the principle in one sentence: "Information lives in design, not paragraphs."